Phases are the stages that a workflow declares in Claude Managed Agents (beta), such as "Read the contracts" and "Reconcile the findings". A workflow is a program an agent writes to run many agents, each in its own session thread. No event and no field links a thread to the phase it works in. A client therefore follows the progress of a workflow run through its phase events, `workflow_run.phase_started` and `workflow_run.phase_ended`, and not through its threads.